At the end of each season, a youth soccer league's developer wants to clear out the scheduling agent's old runs. He would still like a record of how last spring's fixtures were decided, in case a coach asks.

Claude Managed Agents (beta) keeps session history until you delete the session, which leaves him two routes. Archiving a session keeps its history, so the spring sessions can be archived with the record intact. Deleting is the route that ends the retention.

If he deletes, order matters. He should first copy the session's events to his own logs with the events API, download any files the session produced that he wants to keep, and only then delete the session.

His cleanup script also needs one guard: a session whose status is `running` cannot be deleted, so the script should skip those and return to them later.